Two weeks after setting a one-week limit for Claude Desktop's Code tab transcripts, an IT administrator named Lars finds them still in place:

```json
{
  "desktopSessionCleanupPeriodDays": 7
}
```

The key `desktopSessionCleanupPeriodDays` is only one of two tests. Claude Code deletes a Code tab transcript once its modification time is older than both that limit and `cleanupPeriodDays`, the general retention period. Lars left `cleanupPeriodDays` at its default of 30, so his `7` still keeps transcripts for 30 days. A shorter window needs both values lowered.

There is also a delay at the start. Counting from the day the limit takes effect, transcripts of old sessions that the Code tab already lists can stay for up to the longer of the two periods. Covering those listed sessions requires Claude Desktop v4.16336.0 or later.